The two words "verify twice" are expensive in the prompt of a Claude-powered app. In measured benchmark evals, the phrase raised per-case cost, meaning the cost of handling one eval case, by 48%. The increase came from the work that the phrase set off: duplicate lookups and re-deliberation. The 48% figure shows the shape of result to anticipate, and it should be re-measured on the app's own eval.